Reading response data outside the documented Claude API remains possible in Java even though the Anthropic Java SDK's classes are typed around what is documented. The library also supports working with parts of the API that are undocumented or not yet supported. When the property of interest in a response is one of those, the method to call is `_additionalProperties()`, whose name begins with an underscore.